**Q: Can I put an LLM-evaluated hook on `PreCompact` or `Notification` in Claude Code?**

No. Both belong to a group of 20 events that support `command`, `http` and `mcp_tool` hooks but not `prompt` hooks (where an LLM evaluates whether to allow or block) or `agent` hooks (an agentic verifier with tool access). The full group is:

`ConfigChange`, `CwdChanged`, `DirectoryAdded`, `Elicitation`, `ElicitationResult`, `FileChanged`, `InstructionsLoaded`, `Interrupt`, `MessageDisplay`, `Notification`, `PostCompact`, `PostModelSwitch`, `PreCompact`, `PreModelSwitch`, `PreSkillShellCommand`, `SessionEnd`, `StopFailure`, `SubagentStart`, `WorktreeCreate` and `WorktreeRemove`.

For any of these events, write the hook as a shell command, an HTTP endpoint or an MCP tool call.